`gateway` keys in the Helm chart for a Claude Enterprise MCP tunnel can refer to either of two things, because the chart uses that word for the proxy and for the pods. Every one of those pods runs a tunnel client together with the proxy. The value `gateway.replicaCount` is 2 unless you change it. When you add an install to a tunnel that already exists, set it so that the tunnel clients of all installs total no more than three.